"Person not found" flashes on a gym chain's staff tool both when a manager tries to put a new trainer on a Claude Enterprise team and when she tries to take a receptionist off one. The receptionist plainly exists and uses Claude daily.

The tool is collapsing two meanings of 404 from the Admin API's group membership endpoints.

On an add (`POST /v1/organizations/rbac_groups/{rbac_group_id}/members`), 404 says the user belongs to none of the enterprise's organizations. The trainer has to join first, or receive the group through `rbac_group_ids` on an invite.

On a remove (`DELETE /v1/organizations/rbac_groups/{rbac_group_id}/members/{user_id}`), 404 says the user is not a member of that group, which is the receptionist's case.

The developer should choose the message by operation: "Not in the organization yet" for adds and "Not on this team" for removals. Both requests need `write:rbac_groups`.